With four terminals open, Zanele cannot remember which one has the speedier mode on, which is thinking at length, and which was launched as her review agent. She also types into the prompt while in the wrong editing mode.

One Claude Code status line script, which reads session JSON on stdin and prints to the bar at the bottom, can label each terminal. `fast_mode` says whether fast mode is enabled, and `thinking.enabled` says whether extended thinking is enabled. `vim.mode` is `NORMAL`, `INSERT`, `VISUAL` or `VISUAL LINE` when vim mode is enabled. `agent.name` gives the agent name when running with the `--agent` flag or with agent settings configured.

```python
import json, sys
d = json.load(sys.stdin)
tags = ["fast" if d.get("fast_mode") else "",
        "thinking" if d.get("thinking", {}).get("enabled") else "",
        d.get("vim", {}).get("mode", ""),
        d.get("agent", {}).get("name", "")]
print(" | ".join(t for t in tags if t))
```